The `tres-asset-balance-validation` skill in the TRES Finance plugin for Claude Code tells Claude to value both the TRES column and the DeBank column of its balance report with one price, DeBank's token price. With a single price source, equal amounts produce a $0 fiat delta, and any fiat delta shown reflects the actual USD value of the amount discrepancy. The skill warns against using TRES `fiatValue` for one column and DeBank's price for the other.